Omar wrapped his server calls in `try`/`catch`, yet when a flight lookup fails on a bad airport code, the catch block never fires and his Kotlin bot forwards the failure message as though it were data.

In the Kotlin MCP (Model Context Protocol) client, a failing tool doesn't make `callTool` throw. The returned `CallToolResult` has `isError` set instead. The Kotlin MCP client tutorial copies that flag onto the result it sends to Claude:

```kotlin
ToolResultBlockParam.builder()
    .toolUseId(toolUse.id())
    .content(result.content.filterIsInstance<TextContent>().joinToString("\n") { it.text })
    .apply { if (result.isError == true) isError(true) }
    .build()
```

With the flag passed on, Claude (`claude-haiku-5-5` in the tutorial) can read the error message and try something else. Here `result` comes from `mcp.callTool` and `toolUse` is the requesting block. This client uses protocol version 2025-11-25, as supported by the latest stable Kotlin SDK; servers accepting only 2026-07-28 are unsupported.